On Claude 4.6 and earlier models, `text_editor_20250728` costs 745 additional input tokens. That identifier is the type of the text editor tool, which a developer passes to the Messages API so that Claude can view, create and change text files. The 745 tokens are added to the base tokens of the request, and billing follows the standard token pricing of the chosen model. The figure does not carry over to Claude 4.7 and later models or to Claude Mythos Preview, where the addition is 974 tokens.